At a regional theatre, the box-office assistant opens every request with the same long text: seating charts, the season's programme and the exchange rules. Only the patron's question differs. How can all of these requests share the work of processing that text?

The Claude API's prompt caching fits a large system prompt used by many requests. Write `system` as an array of text blocks, and add a `cache_control` marker, known as a breakpoint, to the last block:

```json
"system": [
  {"type": "text", "text": "<large shared prompt>", "cache_control": {"type": "ephemeral"}}
]
```

The patron's question stays in `messages`, which renders after `system` and so falls outside the marked prefix. If the request has tools, they render before `system` and are cached by the same marker. The shared text must be byte-identical across requests, because any change in the prefix invalidates what comes after it.